**Claude Code v2.1.286 and bare mode's session limits**

v2.1.286 is the dividing line for the limits that bare mode (`--bare`) places on a running Claude Code session. Those limits cover MCP servers, system reminders, and background tasks, and in earlier versions they held only partly. An interactive `--bare` session connected the MCP servers that a normal session would. System reminders were sent in every `--bare` session. Background tasks stayed available.